**Which labels does the claude-cookbooks review-issue command suggest, and what is each one for?**

Step 5 of `.claude/commands/review-issue.md` in anthropics/claude-cookbooks has Claude recommend labels based on the issue type. It lists seven:

- `bug` is for bug reports.
- `enhancement` is for feature requests or proposals.
- `question` is for questions.
- `documentation` is for docs improvements.
- `duplicate` is for issues that already exist.
- `wontfix` is for issues that won't be addressed.
- `good first issue` is for simple fixes suited to new contributors.

At this step the labels are recommendations. Claude shows them to the user as part of the review and asks whether to add them.